A nonprofit is winding down, and Ingrid, its office manager, has a checklist of services to close. She is an Owner on the nonprofit's Claude Team plan and started removing members one by one, thinking that would close out the whole thing.

Removing members doesn't delete their accounts or data, and it isn't the route for deleting the organization. To delete a Claude Team or Enterprise plan at the organization level, someone has to reach out to Anthropic Support, and the request must be made by the account's Primary Owner. Ingrid's Owner role isn't enough for this particular request. She needs to ask the nonprofit's Primary Owner, in this case the executive director, to contact Support.